**Why one 4-series model has less to clean up for Claude Sonnet 5.6**

Replacing assistant prefills, dropping unneeded beta headers like `context-1m-2025-08-07`, and rechecking tool input parsing are listed for three starting models on the way to Claude Sonnet 5.6: Claude Sonnet 4.5, Claude Sonnet 4, and Claude Haiku 4.5. Taking out `temperature` and other sampling parameters is listed for those three and one more. That fourth model, which has the sampling step without the prefill, header, and parsing steps, is Claude Sonnet 4.6.